Administrators who want to know how many sessions and tokens each person has used in Claude Desktop's third-party (3P) mode, and what the estimated cost comes to, can see those figures user by user. Two conditions apply. The organization must be managed from the Enterprise Admin Console, reached through Organization settings on claude.ai, and it must have turned on the option that makes users' apps report the counts to Anthropic. That option is usage analytics.